BoardWise is a read-only MCP server on the Claude marketplace through which Claude can surface curated resources for professionals with state licensing-board matters. The situations its listing gives as examples are complaints, CEU audits, consent agreements, hearing notices and self-reports. Whatever BoardWise returns for these situations counts as general educational information, and it is not offered as legal advice.